**Results are filtered, queries are not**

Can an allowlist keep an agent's search query from leaving for the search provider? In Claude Managed Agents (beta) it cannot, because the query is sent regardless. What a developer can restrict is the return path: the sites that results come from, and with them the page text that the agent reads. That restriction is the `allowed_domains` setting (`allowedDomains` in Java and PHP, `AllowedDomains` in C# and Go) on the `web_search` tool.